While adding Claude account login to a fitness-tracking web app, a developer copied the public keys used to verify login tokens into a config file. A reviewer flagged the pasted keys and asked where they ought to come from.

Signing in with Claude (in beta) publishes a discovery document, a description of its endpoints and supported values, at this address:

```
https://identity.anthropic.com/users/.well-known/openid-configuration
```

Two of its fields matter here:

| Field | Value |
| --- | --- |
| `issuer` | `https://identity.anthropic.com/users` |
| `jwks_uri` | `https://identity.anthropic.com/users/jwks.json` |

The `jwks_uri` points to the key set holding the keys that sign ID tokens, the tokens that identify the person who signed in. The fitness app should delete the hardcoded keys and fetch the signing keys from `jwks_uri` instead. Note that the issuer ends in `/users` and is not the bare domain.